Before testing the Claude approval flow, each engineer on a hiking-trail description app generates a self-signed certificate and pins the dev server to one port, believing that the callback must be HTTPS on a fixed address.

Claude Platform OAuth (beta) relaxes both rules for local development. A redirect URI, the address the browser returns to after approval, may use HTTP when its host is `localhost`, `127.0.0.1`, or `[::1]`. Registering an asterisk as the port makes it match any port:

```
http://localhost:*/callback
```

One such entry serves the whole team without certificates. The allowance ends there. A shared test server or a production host must use HTTPS, and the `redirect_uri` in a request must exactly match a URI registered on the app, with no wildcard or prefix matching.